Every keg-inventory update at a craft brewery appears under the name of the developer who built the agent, because her personal token is what the agent sends to the inventory vendor's MCP server. She also has to remember to swap that token regularly.

Workload authorization grants (WAG) address both complaints. WAG is part of agent identity in Claude Managed Agents, and it lets the agent reach an OAuth-protected MCP server as itself, not as the developer. She has no token or secret to create, store, or rotate: she sets up a `wag` credential once, and Anthropic obtains an access token whenever the agent needs one.

When she asks the vendor about support, the name to give is the Workload Authorization Grant draft specification, draft-carleton-workload-authz-grant on the IETF datatracker, on which WAG is based. The feature is in beta on the Claude API and available by request.